**A scheduled job hits a paused tool call: replying from Ruby**

Consider a Claude Managed Agents (beta) session started by a nightly script with no one at the keyboard. A tool-use event arrives with `evaluated_permission == :ask`, meaning the call is held for a verdict. With nobody watching, the right verdict is `"deny"`. In attended runs your own code chooses `"allow"` or `"deny"`, by consulting a person or a rule, but blanket approval of all paused calls is never acceptable. The verdict travels in a `user.tool_confirmation` event that references the tool-use event's `id`.

```ruby
client.beta.sessions.events.send_(
  session.id,
  events: [{type: "user.tool_confirmation", tool_use_id: event.id, result: "deny"}]
)
```